To create and manage Zoom meetings through the REST API, a developer can study an example that walks the whole flow of Create → Update → Start → End → Delete. It includes curl and Node.js code for full CRUD, meaning create, read, update and delete operations, and shows how webhook events integrate with the flow. The example is `examples/meeting-lifecycle.md`, provided by the `build-zoom-rest-api-app` skill in the partner-built Zoom plugin for Claude, which lives in Anthropic's knowledge-work-plugins repository.